`response.parsed_output` holds the parsed result of a structured outputs request in the Claude TypeScript SDK. Structured outputs make Claude's response follow a schema. Two functions split the work: `zodOutputFormat()` transforms the Zod schema, while `client.messages.parse()` validates the response and fills `parsed_output`. The value's type matches the schema that was passed in.

```typescript
const ContactInfoSchema = z.object({ name: z.string(), email: z.string() });

const response = await client.messages.parse({
  model: "claude-opus-5-6",
  max_tokens: 1024,
  messages: [{ role: "user", content: "Extract: John Smith (john@example.com)" }],
  output_config: { format: zodOutputFormat(ContactInfoSchema) }
});

console.log(response.parsed_output);
```